The GitHub plugin for Claude Code lets developers manage four kinds of things on GitHub: repositories, issues, pull requests and workflows. All of this management happens without leaving the development environment, because the plugin connects Claude Code directly to GitHub's platform through the official GitHub MCP server.